When a plugin seems absent on the very first `claude -p` run or the first Agent SDK start, it may have been fetched without being loaded yet. A later start or an SDK reload is the point by which it may come in. Claude Code 2.1.335, released December 3, 2026, made this change for plugins fetched during a headless first start.